# WebSocket messages for UI state in the Claude Agent SDK email agent demo

The email agent in `anthropics/claude-agent-sdk-demos` has a UI State and Components Specification, an undated TypeScript design spec that describes planned behavior and is not a record of what shipped. UI state is persistent, structured data such as expenses, packages or tasks, and components are React components that draw that data in the chat interface. To connect the two in real time, the design adds three messages to the WebSocket protocol. Two travel from server to client, `ui_state_update` and `component_instance`, and one travels from client to server, `component_action`.

```typescript
// Server → client
{ type: 'ui_state_update', stateId: string, data: unknown }
{ type: 'component_instance', instance: ComponentInstance, sessionId: string }

// Client → server
{
  type: 'component_action',
  instanceId: string,
  actionId: string,
  params: Record<string, unknown>,
  sessionId: string
}
```

`ui_state_update` reports a change in data. The server broadcasts it to all clients whenever a UI state instance is created or updated. Its `stateId` names the state, and its `data` field holds the full state object.

`component_instance` reports something new to display. It tells the client that a component instance has been registered and should be rendered in the chat, and it carries the `ComponentInstance` in `instance` together with a `sessionId`.

`component_action` goes the other way. When a component triggers an action, the client sends the component's `instanceId`, the `actionId`, a `params` record with string keys and values of unknown type, and the `sessionId`.

Comparing the shapes shows that the two component messages both include `sessionId`, while the state broadcast has no such field and is identified by `stateId` alone.